**Briefing for Administrators: Controls on Claude and Slack**

*Subject:* permissions, security and connector setup for Anthropic's Claude and Slack integrations, as described at their launch on October 1, 2025.

**What Claude can reach.** Claude in Slack, the app that runs inside a Slack workspace, is bounded by each user's own access. Its searches cover only the public and private channels the user has access to. More broadly, it opens only channels and conversations that the user has permission to view, and it respects all existing Slack permissions.

**Which settings apply.** Anthropic states that Claude in Slack keeps the same security standards and privacy settings as the user's Claude account. The Slack conversations themselves follow the organization's retention policies and security settings.

**Setting up the Slack connector.** The Slack connector is a separate feature that links Slack to the Claude apps so that Claude can search Slack from there. At the October 2025 launch, it was offered to Claude Team and Enterprise plan customers who had installed Claude in the Slack app. Setup follows a fixed order:

1. An admin enables the connector for the organization.
2. Each user then sets it up in the "Connectors" tab of their Claude settings.

Users cannot complete the second step until an admin has completed the first.